**A watermark read from the database loses its suffix**

Kofi's sync job at a bike-share operator keeps its "last seen" time in a database column that stores no zone. The value comes back as `2024-03-01T00:00:00`, and the request for newer sessions fails with a 400:

```text
created_at.gte: Input should have timezone info
```

He is calling the Claude Compliance API's local session list, `GET /v1/compliance/apps/sessions/local`, which covers sessions run on users' machines. This endpoint rejects any timestamp that lacks a UTC offset. The format to send for Compliance API timestamps is RFC 3339 with the offset written out, as in `2024-03-01T00:00:00Z` or `2024-03-01T00:00:00+00:00`. Since Kofi's column holds UTC, he appends `Z` when formatting:

```text
GET /v1/compliance/apps/sessions/local?created_at.gte=2024-03-01T00:00:00Z
```

Using the same formatter for every `created_at.*` and `updated_at.*` filter keeps his other Compliance API calls in the recommended format too.